The advisor tool, a beta feature of the Claude API, accepts fewer advisor models when the request runs on Claude Sonnet 5.6 than on Claude Sonnet 5.5. In particular, Claude Sonnet 5.6 returns a 400 error if Claude Sonnet 5.5 is set as the advisor. Code with that pairing has to switch to a supported advisor, and Claude Sonnet 5.6 itself is one.